An iOS developer embedding Zoom meetings may hit a join or start call that fails with only a generic error, delegate callbacks that never arrive or arrive late, audio problems around route changes and interruptions, or breakage after an SDK upgrade. Those four areas make up the Meeting SDK iOS troubleshooting guide titled "iOS Common Issues", part of the Zoom plugin found in the partner-built folder of Anthropic's knowledge-work-plugins repository on GitHub.